**`Sessions.Events.Send` and `List` in the Anthropic Go SDK**

`client.Beta.Sessions.Events.Send` sends events to a session through POST /v1/sessions/{session_id}/events, and it returns `*anthropic.BetaManagedAgentsSendSessionEvents`. `client.Beta.Sessions.Events.List` issues GET on that same path and returns a cursor page whose items are `anthropic.BetaManagedAgentsSessionEventUnion` values. Both are beta methods in the Anthropic Go SDK, and both take the session ID as the string after the context.

```go
client.Beta.Sessions.Events.Send(ctx context.Context, sessionID string, params anthropic.BetaSessionEventSendParams) (*anthropic.BetaManagedAgentsSendSessionEvents, error)
client.Beta.Sessions.Events.List(ctx context.Context, sessionID string, params anthropic.BetaSessionEventListParams) (*pagination.PageCursor[anthropic.BetaManagedAgentsSessionEventUnion], error)
```